**A leftover log file in a plugin upload**

A long log left in a plugin folder can get the upload refused. If the archive that Anthropic stores for the version is 1 MB and the files unpack to more than 50 MB in total, they pass the limit of 50 times the stored size, a ratio Anthropic can change. With content scanning on, the Plugins API (Claude Enterprise) then responds `400` and its `message` calls the files too repetitive. Data files are another common cause, and deleting or trimming the repetitive file is the fix.